**Q: I'm new to this. After a client call recorded in Grain I usually have to write a recap and sometimes file a ticket. Can the Meeting Memory by Grain plugin draft those, and which part handles it?**

That job belongs to the follow-up component. According to the Claude marketplace listing for Meeting Memory by Grain, follow-up drafts sendable work product from Grain meetings. The listing names seven kinds: a follow-up email, a client recap, an internal update, a brief, a decision log, an evidence pack and a ticket. Both of your cases, the client recap and the ticket, are on that list. Despite its name, follow-up is not limited to follow-up emails, and its description says to use it when the user wants to send, post or file something.